A genealogy-report service generates family histories without streaming and needs wording for one failure: 402 `linked_organization_billing_unavailable`. The service bills each research firm's Claude organization through linked billing, in beta under Claude Platform OAuth.

The meaning depends on when the Claude API raises the error:

- **Before a reply starts:** Anthropic can't bill the organization, for example because it's suspended. The response doesn't say why. The firm should check its Claude account and its billing status with Anthropic.
- **After a reply has started:** usually the credit ran out, though a suspension can also cut a reply. The firm should buy credits on its Billing page or check its account.

A non-streamed request gets HTTP `402` in both cases, so the message should give both sets of advice. A firm with no credit when the request arrives gets `linked_organization_spend_limit_reached` instead.